**In the Python Claude Agent SDK, where do I set the working directory and environment, and add agents, plugins or skills?**

Use `ClaudeAgentOptions`. Its environment fields are `cwd`, `cli_path`, `settings`, `add_dirs`, `env`, `extra_args` and `setting_sources`. Both `cwd` and `cli_path` take a string or a `Path`, and `env` is a dict of strings.

Three fields extend the agent: `agents` maps string keys to `AgentDefinition` objects, `plugins` is a list of `SdkPluginConfig`, and `skills` takes either a list of strings or the literal `"all"`.

```python
from claude_agent_sdk import ClaudeAgentOptions

options = ClaudeAgentOptions(
    cwd="./my-project",
    skills="all",
    include_partial_messages=True,
)
```

Four boolean flags default to `False` until you switch them on: `include_partial_messages`, `include_hook_events`, `forward_subagent_text` and `verbatim_prompts`.